Sometimes an audit of lost reasoning on the Claude API ends with a request: approval of a budget for measurement, or an eval that must exist first. A preserved-thinking migration report places such requests last, directly after its account of what was set where for the production setting, CI replay and alert. An audit can also come back clean, as when an integration on Claude Opus 5.5 replays thinking on most turns with no drops. The report then closes by stating plainly "no changes recommended".